**Swapping the standard and third-party Claude for M365 manifests**

The custom third-party manifest for Claude for M365 is built for one organization and carries its configuration. Swapping the standard manifest for it, or swapping back, leaves storage on the device intact. The chat history list does change, however, because the swap changes the connection mode, and a change of connection mode is an identity change.